**I thought `"tui": "default"` forced the classic renderer everywhere in Claude Code. Why does a background session open in fullscreen?**

The `tui` key doesn't reach that case. It selects Claude Code's terminal UI renderer, where `"default"` means the classic main-screen renderer and `"fullscreen"` means the flicker-free alt-screen renderer with virtualized scrollback. Background sessions that you open from agent view are an exception: they run in the fullscreen renderer every time, whatever `tui` contains. Running `/tui default` won't change them either, because that command just writes the same key. So a fullscreen background session opened from agent view is normal and doesn't indicate a mistake in your settings file.